**Q: I'm new to Claude Code. Can it stop and wait for a human's OK before doing something risky? And what if the person who has to sign off isn't the one at the keyboard?**

Yes, with a hook. A hook is a script that runs before Claude acts, and it can allow the action, ask about it, or block it.

An ask pauses the action until the person running the session confirms it, so it fits cases where that person is the right approver. When the approver is somebody else, such as a release manager, the hook works differently: it looks for that person's recorded approval, for example an approved change ticket, and blocks the action until the record exists.